A language-practice chatbot shortens old messages as the conversation grows. This has run without errors for months on Claude Sonnet 4.6, so the developer assumes it will carry over to Claude Sonnet 5.6.

That track record proves nothing about the new model. When a `thinking` block is sent back to Claude Sonnet 5.6, the Messages API runs a prefix check: the system prompt, tools and earlier messages before the block must be unchanged, or by default the request returns a 400 error. Claude Sonnet 5, Sonnet 4.6, Sonnet 4.5, Sonnet 4 and Haiku 4.5 don't run this check. Claude Sonnet 5.5 and Haiku 5.5 might accept the same request that Claude Sonnet 5.6 refuses.

Before switching, the developer finds the code that rewrites earlier turns, replaces it so history is only appended, and tests directly on `claude-sonnet-5-6`.